Resending a batched Claude API request unchanged is fine after a server error or an expiry, but a validation failure calls for a correction beforehand. Telling these apart in Message Batches API results takes two checks in the Anthropic Python SDK. The outcome in `result.result.type` reveals `"expired"` or `"errored"`. For errored results, the deciding value is the `type` of the doubly nested `result.result.error.error`, where `"invalid_request_error"` marks the requests to repair.

```python
resend, repair = [], []
for result in client.messages.batches.results(message_batch.id):
    if result.result.type == "expired":
        resend.append(result.custom_id)
    elif result.result.type == "errored":
        if result.result.error.error.type == "invalid_request_error":
            repair.append(result.custom_id)
        else:
            resend.append(result.custom_id)
```